**Q: I've always opened chat for questions and Cowork for real work. After our Claude Enterprise org switches to unified Claude, how do I pick the right one?**

You no longer pick. Unified Claude brings chat and Cowork together into one experience, so every conversation starts the same way and in the same place. Ask for what you need, and Claude decides whether the request calls for a quick answer or a bigger task. It moves into a bigger task only when the work needs it, and you don't have to label a request as a task.

Unified Claude isn't yet available for organizations using zero data retention for Claude Code, the HIPAA-ready configuration, or customer-managed encryption keys.